**What scale numbers does the Anthropic and Vapi voice webinar cite?**

Two figures appear on the page for "Voice and Intelligence: Building the Human Interface for Customer Experience," the on-demand webinar featuring Nikhil Gupta of Vapi and Marius Buleandra of Anthropic. The page says: "Built on the platform behind 1 billion+ calls and 1M+ developers." So the claim is more than one billion calls and more than one million developers. Both numbers are the webinar page's own statement, given without a date or a breakdown.